**Turning on web search in the Anthropic Python SDK**

*Q: I'd love for Claude to answer questions from the live web in my Python script. What does the call look like, and what do I get back?*

A: Add the web search server tool, which Anthropic runs on its side, to the `tools` array. Its type is `web_search_20260209` and its name is `web_search`:

```python
import anthropic

client = anthropic.Anthropic()

response = client.messages.create(
    model="claude-opus-5",
    max_tokens=1024,
    tools=[{"type": "web_search_20260209", "name": "web_search"}],
    messages=[
        {"role": "user", "content": "In one sentence, what is Anthropic's latest model release?"}
    ],
)
```

In this `claude-opus-5` example, the response holds the tool call that Claude made, followed by a text answer with the search citations worked into it. One request covers both, so you need no agent loop.